**We set `sshHostProgramsPreinstalled` to `true` for Claude Desktop. Can our users still resume Claude Code sessions that are saved on their SSH hosts, on Amazon Bedrock?**

No. Resuming a host-saved session with `/resume` requires that the device doesn't use preinstalled programs, so `sshHostProgramsPreinstalled` must be unset or `false`.

Check the credential too, because the Claude Code engine needs one on the host. Either of these satisfies that condition:

* The credential kind that you use works on a remote host.
* A launcher that the host's managed settings name starts Claude Code and supplies the credential.

The feature also requires Claude Desktop 6.28899.6 or later and a Linux or macOS host, and the device, the host and the saved session must all use Amazon Bedrock.